How can the maintainer of a construction-estimating tool tell that her restarted agent servers actually picked up the new mail settings? No alert has fired yet, and an empty inbox proves nothing. She runs self-hosted Claude Managed Agents and plans to turn on risk detection, which emails about new high-risk sessions and paused agents.

The startup log gives the answer. Servers that use the email settings write this text when they start:

```text
risk detection digest email: on
```

She searches the startup log for that exact text. This check answers a different question from `cma-server check-mail`, which sends a test email and says whether the SMTP server accepted it. The log entry confirms that the servers themselves use the settings. With both results in hand, she moves on to turning on risk detection for her agents.